Forty landscaping firms use one quoting app, and its developer has been pasting each firm's name into the prompt, hoping that this tells Anthropic whose traffic is whose. Claude Platform has a dedicated mechanism for that. A user profile is the record that Anthropic approves for Enterprise Frontier Safeguards (EFS), and once a customer is onboarded, its ID belongs in a header on every request made for that customer:

```http
anthropic-user-profile-id: <the customer's user profile ID>
```

The header is half of the job. Each request also has to travel through the workspace that matches it, so a firm whose bucket the app vendor holds uses the workspace with EFS on. One prohibition applies whatever the product does: protected health information must never be sent to a workspace with EFS on.